**`browser_state` tab requirements**

`browser_state` is the block the SDK builds from a driver's state report in the browser toolset (beta, Anthropic Python and TypeScript SDKs). The report must include every open tab, and one of them, no more and no fewer, must be active whenever any tab is open. The Claude API places its own limits on the report. A related rule applies to actions: a member that takes a `tab_id` has to act on the tab it names.